**Reconfiguring after a new connection in Claude for Manufacturing**

The config profile contract of the Claude for Manufacturing plugin (`config-profile.md`, in the onboarding skill) lists what a reconfigure of the plant profile touches when a system is newly connected. There are three places: the connector lines, that system's line under `### Systems`, and the source clock table. In the contract's example profile, connector lines and a systems line look like this:

```markdown
- **Connectors live:** Microsoft 365, Oracle NetSuite
- **Connectors not live:** Autodesk Fusion
```

```markdown
### Systems

- **ERP:** Oracle NetSuite - live (supported)
```